**Q: Claude's Regulatory Legal plugin is basically an alert feed, isn't it? It tells you a new rule came out and stops there?**

It goes further than alerts. Anthropic says that the Regulatory Legal plugin for Claude watches regulatory feeds and then filters them by your materiality threshold, meaning the level at which you consider a development significant. It also diffs new rules against your policy library, which is to say that it compares them with the policies you already have. Regulatory Legal tracks gaps and comment deadlines, and it drafts proposed policy updates. Those updates are proposals, drafted for review.